**I saw something called Wiley Scholar Gateway in the Claude marketplace. What is it supposed to do?**

Wiley Scholar Gateway is a connector, an add-on that you attach to Claude, and its tagline in the Claude marketplace is "Enhance responses with scholarly research and citations." According to that listing, the connector enables Claude to generate responses grounded in peer-reviewed sources. Those responses come with verifiable citations and DOI links, where a DOI (digital object identifier) is a persistent identifier for a publication. The listing's claim therefore has two parts: the answer rests on peer-reviewed research, and the citations and DOI links give a reader something to check it against.